**Device, group and search tools in the Automox MCP server**

The Automox MCP (Model Context Protocol) server, which connects Claude to an Automox environment, has tools for devices, groups and searches. They include `advanced_device_search`, `batch_update_devices`, `delete_device`, `create_server_group`, `check_group_exclusion_status`, `create_saved_search` and `create_zone`. These seven names come from the tool list on the plugin's Claude marketplace page and are a small share of its 133 MCP tools.